A session that ends with an unfinished step is the sign that Office crashed, was force quit or reloaded, and it is how Claude for M365 recognizes those events. Such endings become more frequent as files get bigger, and sessions on bigger files last longer too. No single file size marks a cutoff, because the increase in risk is gradual.